Pavel supports a team whose Claude Code plugin connects an in-house language server. The server keeps dropping, although its author insists the process has no bug that would make it crash.

Claude Code may be the one ending the connection. It disconnects a plugin's LSP server in three cases: message headers larger than 64 KiB, a message body larger than 32 MiB, or non-protocol output such as log text written to stdout. Each disconnect is counted as a crash for the server's `restartOnCrash` and `maxRestarts` settings, the fields that govern restarts.

To learn which case applies, Pavel starts Claude Code with debugging on:

```bash
claude --debug
```

Claude Code then writes an error naming the cause to the debug log. If the cause is stray logging, the author should send it to stderr.